**Having Anthropic make a session's GitHub requests**

Requests from `gh`, `git`, or another program in a Claude Code session can be relayed by the self-hosted Agent Proxy to Anthropic, which then makes them to GitHub with access that claude.ai set up for the session. The program has to trust the proxy's interception CA, the certificate authority used for decrypting session requests. Start the runner with this environment variable or this flag:

```
CLAUDE_RUNNER_USE_GIT_PROXY=1
```

```
--use-anthropic-git-proxy
```

The access provided this way is called Anthropic-managed git.